If a prompt tells Claude to use a Python package that is not already present in its server-side sandbox, that package cannot be added during the run. The environment is cut off from the internet, which rules out runtime installation. A task should therefore be planned around what is pre-installed, for example scikit-learn, openpyxl or pdfplumber. This restriction belongs to the code execution tool of the Claude API, whose container offers only its pre-installed libraries.